Bakers use a costing assistant on Claude Fable 5 to scale recipes and price orders. Its requests carry no `thinking` field. After noticing that retries of declined requests on Claude Opus 4.8 ran without any reasoning, the developer turned thinking on in the retry alone, and the fallback credit token sent with it stopped matching.

Two rules explain this. Claude Opus 4.8 runs without thinking when a request has no `thinking` field. A retry that redeems fallback credit must also match the refused request, and adding `thinking` only on the retry fails that match.

The fix belongs in the first request. The assistant sends this on the original Claude Fable 5 call and repeats it on the Opus 4.8 retry:

```json
{"thinking": {"type": "adaptive"}}
```

Opus 4.8 then keeps thinking, and the field is the same in both requests.